# Grading rubric for an Agent Skill writing workshop

Participants submit a `SKILL.md`, the file that holds an Agent Skill's instructions for Claude. Graders score four criteria.

**1. Durability.** Full marks go to content that will not become outdated. A submission loses marks for text like this, which will become wrong:

```markdown
If you're doing this before August 2025, use the old API.
After August 2025, use the new API.
```

The better version leads with only the current method, for example "Use the v2 API endpoint: `api.example.com/v2/messages`" under a "Current method" heading.

**2. Vocabulary.** Graders search for several words naming one thing. Mixing "API endpoint" with "URL," "API route" and "path" fails, as does mixing "extract" with "pull," "get" and "retrieve," or "field" with "box," "element" and "control." A single term per concept makes the instructions easier for Claude to parse and follow.

**3. Gating.** For submissions that edit Word documents as unpacked XML, the rebuild must wait for validation, and a test must come after it:

```markdown
4. **Only proceed when validation passes**
5. Rebuild: `python ooxml/scripts/pack.py unpacked_dir/ output.docx`
6. Test the output document
```

An entry that runs `pack.py` without the bolded gate, or that ends at the rebuild, is incomplete.

**4. Template strictness.** When the output has strict requirements, as API responses and data formats do, the template should be introduced with "ALWAYS use this exact template structure". A strict report template earns full marks when it fixes an executive summary of one paragraph, key findings that each carry supporting data, and a numbered list of specific, actionable recommendations.